**I thought a Stop hook in Claude Code blocked forever until my check passed, but Claude ended its turn with the check still failing. Is that a bug?**

It's probably the block limit. A `Stop` hook runs when Claude tries to finish its turn and sends it back to work by exiting with code 2, but Claude Code caps how long that can repeat. Once the hook has blocked eight stops consecutively and Claude made no tool call between them, Claude Code ignores the next block and lets the turn end.

The cap concerns an unbroken run of blocks with no tool use in between. If eight is too low for your workflow, set `CLAUDE_CODE_STOP_HOOK_BLOCK_CAP` to raise it.